**Why `/v1/files` may still return the older response format**

An integration that keeps seeing the previous response format from `/v1/files` on the Claude API should check its beta headers. Such requests succeed, but the older shape comes back for as long as they include the Files API's former beta header. That header stopped being required on August 19, 2026, when the Files API left beta, both for file endpoints and for Messages API requests that reference uploaded files. Its value is `files-api-2025-04-14`.